The value `2026-10-21` appears in the Claude API reference's sample call for fetching an organization invite, where curl sends it with the flag `-H 'anthropic-version: 2026-10-21'`. It belongs to the `anthropic-version` header, a string that the beta Get Invite endpoint, `GET /v1/organizations/invites/{invite_id}`, lists as optional and does not mark as required.